An integration engineer has an agent that spots upcoming product launches, and sometimes a launch needs a full review memo from a different agent. He asks how the first agent should trigger the second.

In the managed-agent cookbooks of Anthropic's anthropics/claude-for-legal repository, named agents never call each other directly. When one needs another, as when `launch-radar` surfaces a launch that needs a full review memo, it emits a `handoff_request` in its output. A separate router picks that up: either the reference script `scripts/orchestrate.py` or the team's own event bus. The router delivers the request to the target session as a new steering event, the message that directs an agent. The reference script hard-allowlists targets and schema-validates payloads. He can run `orchestrate.py` or build the same routing into his existing event bus.